# Design Note: A Per-Product Usage Dashboard for Claude Enterprise

**Goal.** Show connector usage and artifact activity for each Claude product in one internal dashboard.

**Connector data.** The connector panel calls Get Connector Usage, a beta Claude API endpoint open to Claude Enterprise organizations through an API key with the `read:analytics` scope. The key is sent as a Bearer token in the `Authorization` header. We group by product, since rows include `product` only in that case. The `-g` flag stops curl from interpreting the brackets.

```bash
curl -g 'https://api.anthropic.com/v1/organizations/analytics/connectors?group_by[]=product' \
    -H 'anthropic-version: 2026-10-21' \
    -H "Authorization: Bearer $ANTHROPIC_API_KEY"
```

**Column set.** The panel has five columns, one for each value that `product` can take: `chat`, `claude_code`, `cowork`, `office_agent` and `chat_cowork_unified`. These are the canonical Cost & Usage product names, so we store them unchanged. The fifth is labeled "Chat and Cowork unified", the mode that puts Cowork's features inside claude.ai chat.

**Office detail.** `office_agent` is a single product value, and individual Office applications are not `product` values. To show them, the panel expands an `office_agent` row and reads its `office_metrics` object, which has entries for `excel`, `outlook`, `powerpoint` and `word`.

**Artifact data.** The artifact panel uses the organization analytics `/artifacts` endpoint and needs four columns. Only `chat`, `claude_code`, `cowork` and `chat_cowork_unified` occur there, because those surfaces are the ones that create artifacts. The `office_agent` column is left out of this panel.

**Freshness.** Connector data is typically available with a 1-day lag and may be revised by a few percent over the following days, so the job fetches recent days again.